**We're migrating Claude prompt caching from the default lifetime to `"ttl": "1h"`. What happens to entries still alive from the 5-minute days?**

Two rules cover them. First, reading an entry that was cached with a 5-minute TTL restarts its 5-minute lifetime, even though the request now asks for `"ttl": "1h"`.

Second, a hit on such an entry is not always counted as a read. The Claude API charges cache read tokens up to position `A`, the token count at the last cache hit. A hit on a 5-minute entry doesn't count toward `A` when a 1-hour `cache_control` block after it is a miss. `A` is then the last hit that does count, or 0, and the tokens from `A` to the last 1-hour breakpoint are charged as 1-hour cache writes.